**Q: When my React component with the Zoom UI Toolkit goes away, calling `destroy()` is the whole cleanup, yes?**

The React example in the partner-built Zoom plugin for Claude does more than that. Its `useEffect` return function calls `closeSession` on the container first and `destroy()` on the Zoom Video SDK UI Toolkit second. It also sets a `mounted` flag, which starts as `true`, to `false`:

```typescript
return () => {
  mounted = false;
  if (uitoolkitRef.current && containerRef.current) {
    uitoolkitRef.current.closeSession(containerRef.current);
    uitoolkitRef.current.destroy();
  }
};
```

The flag matters because initialization is asynchronous: the component fetches a token and imports the toolkit before joining. A check placed ahead of `joinSession` stops the component from joining a session if it unmounted during that wait:

```typescript
if (!mounted || !containerRef.current) return;
```